**`CLAUDE_CODE_DISABLE_MOUSE_CLICKS`**

`CLAUDE_CODE_DISABLE_MOUSE_CLICKS=1` turns off click, drag, and hover handling in Claude Code's fullscreen rendering (a research preview) while keeping wheel scrolling. Claude Code still captures the mouse, so the wheel and touchpad scroll the conversation but left clicks do nothing inside Claude Code. Native click-and-drag selection still requires holding your terminal's key, such as `Option` in iTerm2 or `Fn` in Terminal.app. Right-click and middle-click paste continue to work on terminals that support them. If `CLAUDE_CODE_DISABLE_MOUSE`, which disables mouse capture altogether, is also set, it takes precedence.